Blocking Claude from certain Slack channels, having it join new public channels on its own, or giving many channels the same bundle (a set of connectors, domains, repositories, plugins, and instructions) can all be driven by what the channels are called. An admin defines name patterns for this at `claude.ai/admin-settings/claude-tag`, under the Claude Tag feature called **Channel name rules**. Automatic joining applies to new public channels.